# `disableDeepLinkRegistration` and other requirements for plugin server sign-in

`disableDeepLinkRegistration` must be unset or `false` for users of Claude Desktop on 3P to sign in to a plugin's MCP server outside Code, and their browsers must be able to open `claude://` links. The server's `.mcp.json` entry must omit `oauth.clientId` and `headersHelper` and contain no `${…}` placeholder in `url` or `headers`. The authorization server must support dynamic client registration and accept this redirect URI:

```
claude://claude.ai/mcp-auth-callback/sdk
```

These are the main requirements. Replace a server that can't satisfy them with a managed MCP server.